**New repo, no `claude-lock.json` yet. Can I let the GitHub Actions workflow do the very first `ant apply` and create it?**

No, do the first one on your own machine. Run `ant apply` locally, commit the `claude-lock.json` lockfile that it writes, and turn the workflow on only after that.

The reason lies in the workflow's final step, which saves the record of your Claude API resources with commands like these:

```bash
git diff --quiet claude-lock.json && exit 0
git commit -am "Update claude-lock.json [skip ci]"
```

That step commits changes only to a lockfile Git already tracks. A lockfile first created in CI wouldn't reach your default branch, and the next run would create the same resources again.